Marketing coordinator Ximena tries to add a tool that a contractor sent her to Claude Desktop and sees: "This extension isn't signed. Ask your administrator to allow it or install a signed version." She is puzzled, because an older unsigned tool on the same laptop works fine.

Her IT department has set the device key `isDesktopExtensionSignatureRequired` to `true`. A device key is a setting that a device management tool installs on a computer, and it applies whichever account signs in. With this key at `true`, members can't install an unsigned desktop extension, the kind of local MCP server packaged as an `.mcpb` file, and they get that message.

The key affects installation only. Unsigned extensions that a member already has keep working, which explains her older tool. Ximena can ask the contractor for a signed version or take the request to her administrator.